An engineering manager whose team depends on a library sees that a change has landed in its repository. He asks how such changes reach the package registry, and whether somebody always has to push them out by hand.

For the Anthropic SDK for TypeScript (`@anthropic-ai/sdk`), the answer depends on how the change was made. The CONTRIBUTING.md of anthropics/anthropic-sdk-typescript says that changes made via the automated release PR pipeline (PR meaning pull request) "should publish to npm automatically." For changes that aren't made through the automated pipeline, the guide says a contributor may want to make releases manually. The manual route it describes is running the repository's `Create releases` GitHub action with the path of the package to publish, and it tells contributors not to publish from their own machines.